Getting interrupted work moving again in Claude Managed Agents (beta) may take an explicit step from the client. A `user.interrupt` ends no dynamic workflow run, yet the runs might hold until the agent is told to go on, and a paused run's lifetime might keep passing meanwhile. A session that is `idle` with `budget_reached` needs its budget raised or removed first. The step itself is a `user.message` that asks the agent to continue its runs.